**Q: Isn't the whole benefit of using AI for teaching materials that prep goes faster?**

Speed is part of it, but Claude Academy's AI Fluency for Educators course doesn't treat it as the main gain. Lesson 4 acknowledges that building materials with AI saves time, then places the real transformation in quality. By quality it means materials that build coherently, align with objectives, and embody your pedagogical vision.

The lesson's takeaway is to focus on coherence and quality, not just efficiency. Its reflection questions follow the same line. They ask how established context affected the quality of the materials generated, and how those materials built on and referenced each other.